A music-licensing marketplace's verifier works for no one on its first day: each call for Anthropic's signed access record comes back `400`. On the Access Transparency transparency log endpoints (beta, Compliance API), that status has a fixed set of causes to work through.

1. `anthropic-version` is empty or is not an available version.
2. `organization_id` is malformed, or it was omitted while using a parent-organization key.
3. The request carries an unknown query parameter, or one of the endpoint's own parameters is not valid.
4. The Compliance API is not enabled.
5. The Compliance API is enabled for your organization but not for its parent, and the key covers the whole parent organization.

The first three are fixed in the request itself. The last two concern enablement and the key's reach, so check them when the headers and query string are correct.